Satispay's engineers built reusable assets on top of their default Claude tooling, Anthropic's case study reports. Standard Java scaffolding for new services and tests started from an encoded pattern instead of a blank file, and modernization approaches were packaged into subagents so the next team inherited the work. AWS Lambda functions for data transformation, once written by hand, were generated from a specification by an internal subagent connected to an MCP server. Build time fell from three to five days to under an hour.